A harbor pilot-scheduling tool has an agent that writes a traffic brief at 6 AM daily. It was switched off from Monday night and switched back on at noon on Thursday. The developer expected a brief to appear promptly, and none did.

This is how unpausing works for a scheduled deployment, the cron-driven way to start sessions in Claude Managed Agents (beta). Unpause clears `paused_reason` and picks the schedule up at its next occurrence, here Friday at 6 AM. The triggers for Tuesday, Wednesday and Thursday fell within the pause, and missed triggers are never backfilled. If Thursday's brief is still wanted, a manual run creates a session immediately. In Python:

```python
client.beta.deployments.unpause(deployment.id)
run = client.beta.deployments.run(deployment.id)
```